An economics teacher pastes a link to her lesson, but the page returns nothing readable. She would not want worksheets built on a guess about what the lesson said.

When a social studies lesson arrives by URL (Scenario B2), Anthropic's `k12-lesson-differentiation` skill tells Claude to fetch it and read the content first, then confirm grade level, subject, standard, learning objective and lesson structure. If the fetch fails or returns unusable content, Claude is told to surface the error clearly and ask her to paste the lesson text or upload the file. The instruction reads: "Do NOT silently fabricate a lesson."

A successful fetch completes Step 1 only. Claude must continue to Step 2, Ground in standards. The skill calls skipping Step 2 after a URL fetch the same critical failure as skipping it for an uploaded lesson.